Cached tokens still count toward the context window, so a Claude API chat loop that tracks only `input_tokens` and `output_tokens` undercounts whenever prompt caching serves part of the request. The Claude Cookbook's session memory compaction recipe, published January 16, 2026 and written for the Anthropic Python SDK, avoids this by summing new input, cache reads and output into `current_context_window_tokens`. A `getattr` default combined with `or 0` guards against an absent cache value. That calculation lives in the `chat()` method of the `InstantCompactingChatSession` class.

```python
usage = response.usage
cache_read = getattr(usage, "cache_read_input_tokens", 0) or 0
self.current_context_window_tokens = (
    usage.input_tokens + cache_read + usage.output_tokens
)
```